A grant writer at a small medical foundation keeps asking Claude which studies exist for a rare condition, then spends evenings checking a public registry by hand and pasting entries back into the chat.

The ClinicalTrials.gov connector removes that copying. It is a remote connector that gives Claude access to ClinicalTrials.gov API v2, so Claude can search trials, analyze endpoints (the outcome measures of a trial) and support clinical, regulatory and patient-supporting research workflows. ClinicalTrials.gov is the world's largest clinical trial registry. The National Library of Medicine (NLM) at the National Institutes of Health (NIH) manages it, and it holds over 500,000 registered trials across 221 countries and territories.

As an individual Claude user, she opens Settings > Connectors, finds "ClinicalTrials.gov" and clicks "Connect". She can then ask Claude to find trials for the condition in plain language.